Two developers of a model-railway layout planner disagree over a line in their stack notes. Their assistant talks with hobbyists while a long track simulation runs. One believes that this keep-talking option is a separate add-on with its own HIPAA status, so he left the field blank.

The option is async tools in Claude Managed Agents (beta), which lets an agent keep working and replying while its tool calls run. It has no separate status. HIPAA is marked "Not eligible", and that applies to all Managed Agents sub-features, async tools included.

The field should read "Not eligible". In practice, any workload that requires HIPAA eligibility can't rely on async tools. Creating the session without `async_tools` doesn't change the answer, since the status covers every Managed Agents sub-feature. The applicable endpoints are `/v1/agents`, `/v1/sessions`, and `/v1/environments`.